**Adaptive thinking and effort in the current Claude lineup**

Claude models have used two ways of governing how much they think. Extended thinking, found on earlier models, is the manual mode: the developer supplies a `budget_tokens` value. Adaptive thinking moves the decision to the model, which judges how much to think, steered by the effort parameter.

Claude Fable 5.2 uses adaptive thinking, and it is always on and cannot be turned off. A developer working with this model controls thinking depth through effort. Claude Opus 5.6 and Claude Sonnet 5.6 also have always-on adaptive thinking. Claude Haiku 5.5 supports adaptive thinking too, but its specification says only "Adaptive" and lacks the "always on" qualifier that the other three carry.

Effort has a default on the Claude API, and the default depends on the model. A request to Claude Fable 5.2 that does not set effort runs at `high`. The same omission gives `medium` on Claude Opus 5.6, on Claude Sonnet 5.6 and on Claude Haiku 5.5. Among these four models, Claude Fable 5.2 is the only one that starts at `high`.

Effort also connects to speed. Each model has a comparative latency label, relative to the current lineup: Moderate for Claude Fable 5.2 and Claude Opus 5.6, Fast for Claude Sonnet 5.6, Fastest for Claude Haiku 5.5. A label is not a measurement of any one request. Three things determine actual latency: how long the prompt is, how long the output is, and the thinking effort. Claude Fable 5.2 and Claude Opus 5.6 have the same label but different default effort levels, so a timing comparison between them should record which effort each request used.